Kenji, a platform developer at a game studio, hosts two things on the same origin: the service that hands Claude Desktop its settings, and the studio's internal catalog of plugins. The settings fetch already authenticates with request headers, and he would like catalog requests to carry the same ones.

Claude Desktop on third-party (3P) deployments can reuse them. The settings service is a bootstrap server, and its request headers come from `bootstrapHeaders` (static values) and `bootstrapHeadersHelper` (an executable that prints headers), both available since version 1.32885.1. The app also sends those headers to a plugin marketplace when two conditions hold. The marketplace is on the bootstrap server's own origin, and its entry in `allowedPluginMarketplaces` sets:

```
credentialKind: "inferenceCredential"
```

Kenji's catalog meets the first condition already, so he adds that setting to its entry. A marketplace hosted on another origin falls outside this rule.